**Q: I'm new to this. After the Brand Voice plugin analyzes my materials, what shape does the result take?**

You get one unified guideline document. The guideline-generation skill in Tribe AI's Brand Voice plugin for Claude Cowork merges all of its findings into a single document that follows the template in `references/guideline-template.md`. Three key sections are called out. The "We Are / We Are Not" table pairs each brand attribute with its counter and serves as the core brand identity anchor. Voice Constants vs. Tone Flexes clarifies what stays fixed and what adapts. The Tone-by-Context Matrix sets out formality, energy and technical depth for contexts such as cold outreach, enterprise proposals and social media.